**We run message threads on two platforms and several Claude models. Do I need some compaction beta flag to shrink a conversation everywhere with one code path?**

You don't. Write the summary in your own code, and no beta header is needed beyond `message-threads-2026-08-12`, the one that message threads already require. A thread is a server-held, append-only conversation, so you compact it by starting a fresh one. Send your summary as an ordinary message in a new Messages API request that has this field:

```json
"thread": {"type": "create"}
```

Include `system` and `tools` in that request, as on any create request, then continue from the new response `id`. This approach works on every model and every platform that supports message threads, so one implementation covers your whole setup.